**RBAC Group `name` and uniqueness**

The `name` of an RBAC Group is not uniqueness-enforced in the Claude API's RBAC Groups API, which is available to Claude Enterprise organizations only. A request to `POST /v1/organizations/rbac_groups` whose `name` matches that of an existing group is therefore not rejected as a duplicate. Sending `"Engineering"` when the tenant already has a group called `"Engineering"` is one such case.